**Q: We're automating role changes and offboarding for our Claude Console org. Can the API handle everyone, admins included?**

It handles role changes and removals, but admins can't be removed through the Admin API. For other members, the Anthropic Python SDK (`anthropic>=1.1.0`) has two methods: `client.beta.organization.users.update()` changes a member's organization role, and `client.beta.organization.users.remove()` offboards them.

Look the person up by email first, then act on the record. With an admin-authenticated client:

```python
member = next(iter(client.beta.organization.users.list(email="teammate@example.com")), None)
if member:
    member = client.beta.organization.users.update(member.id, role="developer")
```

Your automation should skip removal for anyone who is an admin. It also can't promote someone to `admin`, because that role can only be granted in the Console.